**Worked example: reading Claude Opus 4.8's metadata over raw HTTP**

The Claude Models API needs no SDK. A `curl` request to the model's URL, with an API key header and a version header, returns the metadata as JSON:

```bash
curl https://api.anthropic.com/v1/models/claude-opus-4-8 \
  -H "x-api-key: $ANTHROPIC_API_KEY" \
  -H "anthropic-version: 2026-10-21"
```

An abridged response, with `...` marking omitted entries:

```json
{
  "id": "claude-opus-4-8",
  "display_name": "Claude Opus 4.8",
  "max_input_tokens": 1000000,
  "max_tokens": 128000,
  "capabilities": {
    "image_input": {"supported": true},
    "structured_outputs": {"supported": true},
    "thinking": {"supported": true, "types": {"enabled": {"supported": false}, "adaptive": {"supported": true}}},
    "effort": {"supported": true, "low": {"supported": true}, ..., "max": {"supported": true}},
    ...
  }
}
```

Start with the limits. `max_input_tokens` is the context window, which for Claude Opus 4.8 is 1000000 tokens. `max_tokens` caps output, here at 128000 tokens.

Next come the features. Claude Opus 4.8 accepts image input, which is how the API reports vision, and it supports structured outputs.

The `thinking` block needs a closer look. Its top-level flag is true, yet the two types differ: `adaptive` is supported and `enabled` is not. Reading only the outer flag would miss that distinction.

The `effort` block has a similar two-tier layout, with one overall `supported` flag followed by an entry for each level. The visible entries show that Claude Opus 4.8 supports both `low` and `max`. The API has matching entries for `medium` and `high`, which this excerpt does not display.